**Web search in the new Claude experience**

Web search has no toggle in the new Claude experience, the version of Claude that merges Claude Cowork and chat into a single entry point. Claude searches the web when a search helps with the request, so there is no toggle to switch on first. The new experience is available on Pro, Max, and Ultra plans on web, desktop, and mobile, rolling out in stages. Team and Enterprise plans have it where Chat and Cowork unified is turned on.